A support lead named Tomás checks his help bot by matching its replies against model answers word for word. Good paraphrases keep failing, and he no longer trusts the score.

Grading with a Claude judge fits his problem, as shown in the Claude Cookbook's retrieval augmented generation (RAG) guide of July 2, 2024. In its recorded end-to-end evaluation, Claude 3.5 Sonnet compared each generated answer with a reference answer and graded on substance. Different wording did not count against an answer, and neither did extra detail, provided the core content survived.

Two faults earned an incorrect mark: contradicting the reference, or omitting a critical point. One answer failed for implying that Claude Instant 1.2 was faster than Claude 3 Haiku, the reverse of the reference. Another failed for leaving out base64 encoding of images. Tomás should write references that state the critical points plainly.